A Claude API request can have several parts that take up input tokens: a system prompt, messages, files inside those messages, and tools. All of them are included in the one number that `client.messages.count_tokens()`, the token counting call, returns. The result therefore describes the full input of the request and not just the text of the user's message. Files need to be supplied as base64 for the count, because the call can't count one sent by file ID or URL.